Shelf labels at a hardware store have room for two short lines. The developer who generates label text with Claude gets a paragraph for one product and a slogan for the next, so he has written a script that chops off the excess.

The prompt is the better place to fix this. Current Claude models, including Claude 4.6 and later models and Claude Haiku 4.5, respond well to instructions that are clear, direct and explicit. Being specific about the output format and the constraints can improve results. In place of "write label text", he states exactly what must come back:

```text
Write shelf label text in exactly two lines. Line 1 is the product name and size. Line 2 is its main use, in six words or fewer. Use plain text with no punctuation at the end.
```